The report-builder skill in Anthropic's Small Business plugin starts by looking for a saved definition of the requested report. It tells Claude to read `reference/saved_reports.md` and also to check the working directory for `report-definitions.md`, the file where definitions land when the skill folder isn't writable. If the owner says "same report as last time" or "run the weekly one," or names a report that already has a definition, Claude is to skip the interview and go directly to pulling the data.